**To get the second page of a workspace's service accounts from the Claude API, do I just send page=2?**

No, `page` is not a page number. On the beta List Service Account Workspace Members endpoint (`GET /v1/organizations/workspaces/{workspace_id}/service_accounts`), the optional `page` query parameter is a string that takes an opaque cursor, meaning a value you copy from the previous response's `next_page` field without interpreting it.

Make the first request without `page`, read `next_page`, and send that value as `page` on the following request. Stop once `next_page` is null, which means there are no more results. Use `limit` (default 20, from 1 to 100) to size each page. The endpoint needs an `org:admin`-scoped OAuth access token; Admin API keys are not accepted.